# Migration walkthrough: narrowing a Claude Tag Bundle from a workspace to chosen channels

An administrator once attached a Bundle to an entire Slack workspace, which let Claude use it in public and private channels alike. The goal now is to limit it to three private channels, using the Claude Tag API (beta, Claude Enterprise organizations only). A Bundle is a named set of access, and each of its attachments is a Bundle target.

**Take inventory.** See where the Bundle is attached. The result supplies each target's `btgt_` ID, which a detach request sends together with the Bundle's `capp_` ID, and it exposes attachments that would keep the access alive.

**Rule out on-call.** Stop if the Bundle belongs to an on-call setup, since the API can't attach or detach it. Attachments in a channel or workspace that such a setup manages are likewise beyond the API, so a managed workspace blocks the detach below.

**Flag shared channels.** When a channel is shared with another workspace, the set of Bundles that apply in it changes. Review these channels one at a time.

**Attach to the three channels.** Each must already be set up, because attaching never sets a channel up.

**Detach from the workspace.** A detach removes one attachment and Claude keeps access through any other, which helps here: the three channels stay covered by their own targets.

**Clean up leftovers.** The same rule cuts the other way for a fourth channel with an older target of its own. It needs a separate detach, and its running sessions might still keep the Bundle's plugins and instructions.